Cleaning up, recording statistics about a session, or saving its state as Claude Code closes the session are jobs for a hook that fires once at the end. That hook event is `SessionEnd`. It is the wrong tool for preventing an exit, because it can't block termination. It is also the wrong place to show the user a message through JSON output: fields like `systemMessage` returned from a `SessionEnd` hook are thrown away by Claude Code.